The `pending` status in `programs.efs.status` (`Programs.Efs.Status` in C# and Go) says that Anthropic has not decided yet whether to approve a user profile for Enterprise Frontier Safeguards (EFS). During that time the platform keeps the customer's requests out of the workspace with EFS on and retrieves the profile again later. A status that stays `pending` has a specific fix to look at: the one for a mark made under the zero data retention (ZDR) terms.